"Manage and automate your support tickets" is the tagline of a plugin in the Claude marketplace aimed at support ticket work, and that plugin is Unthread. Someone looking to bring ticket management into Claude can go to its page among the marketplace plugins, at claude.com/marketplace/plugins/unthread, and use the "Add to Claude" link there to add it.